Ideas, including those from customers and the field, can lose context or stall before product owners decide on them. One suggested remedy moves in steps: first a PRD written by the product owner with Claude (Crawl), then an `intent.md` stating what to build, drafted through a governed skill and accepted or closed by the owner (Walk). Finally a plugin carries the organization's intent definition, and Claude's automatic draft is merged into the git feature branch for Claude Code to reference (Run). This Plan-stage progression comes from Anthropic's December 17, 2026 article "The path to an AI-native SDLC", by Louis Claxton, Reshmi Krishna and Bernard Park.